**One model and one token limit across all meta-summarization calls**

Changing a single argument switches the model for a whole chunk-and-combine run in Anthropic's Python legal summarization example. Every per-chunk request and the closing merge request receive identical `model` and `max_tokens` values, which are `"claude-opus-5-6"` (Claude Opus 5.6) and 16000 unless the caller overrides them. The per-chunk work is delegated to the single-pass summarizer `summarize_document()`, with `chunk_text()` supplying the pieces:

```python
chunk_summaries = [
    summarize_document(chunk, details_to_extract, model=model, max_tokens=max_tokens)
    for chunk in chunk_text(text)
]
```

The function that holds these defaults and passes them along is `summarize_long_document()`.